# Decision guide: which Get External Key request fits your platform?

Get External Key, a beta organization endpoint of the Claude API, reads one CMEK (customer-managed encryption key) external key config by ID. It can be called three ways, and the choice follows from where you access Claude. Every URL ends in `/v1/organizations/external_keys/$EXTERNAL_KEY_ID`. All three examples send `anthropic-version: 2026-10-21`, a header that is optional for this endpoint. The host and the credentials are what differ.

**You call the Claude API directly.** Use `api.anthropic.com` with your Anthropic API key as the Bearer token.

```bash
curl https://api.anthropic.com/v1/organizations/external_keys/$EXTERNAL_KEY_ID \
    -H 'anthropic-version: 2026-10-21' \
    -H "Authorization: Bearer $ANTHROPIC_API_KEY"
```

**You use Claude Platform on AWS.** Sign the request with AWS SigV4. The AWS access key pair goes in `--user`, and the session token and workspace ID each travel in a header. The region appears in both the host name and the `--aws-sigv4` value.

```bash
curl https://aws-external-anthropic.$AWS_REGION.api.aws/v1/organizations/external_keys/$EXTERNAL_KEY_ID \
    -H 'anthropic-version: 2026-10-21' \
    --aws-sigv4 "aws:amz:$AWS_REGION:aws-external-anthropic" \
    --user "$AWS_ACCESS_KEY_ID:$AWS_SECRET_ACCESS_KEY" \
    -H "x-amz-security-token: $AWS_SESSION_TOKEN" \
    -H "anthropic-workspace-id: $ANTHROPIC_AWS_WORKSPACE_ID"
```

**You use Google Cloud (Anthropic managed).** Call `claude.googleapis.com` with the project in the URL, and obtain the Bearer token from gcloud's application-default credentials.

```bash
curl https://claude.googleapis.com/v1/projects/$ANTHROPIC_GOOGLE_CLOUD_PROJECT/locations/global/claudeOrganization/invoke/v1/organizations/external_keys/$EXTERNAL_KEY_ID \
    -H 'anthropic-version: 2026-10-21' \
    -H "Authorization: Bearer $(gcloud auth application-default print-access-token)"
```

Two of the three forms use `Authorization: Bearer`, but with different secrets: an Anthropic API key for the direct call and a gcloud access token for Google Cloud. Only the AWS form includes `anthropic-workspace-id`.